# Worked Example: Expanding a Ticket-Classification Prompt

Anthropic's AI agents solutions page illustrates prompt improvement with a customer support task. The starting prompt is short, and the double-braced names in it are variables:

```
Classify all customer support tickets into the most relevant category. Here is the list of categories to choose from: {{CATEGORY_LIST}} Here is the content of the support ticket: {{TICKET_CONTENT}}
```

The requested change is one sentence: "Please include a rationale for the classification."

The improved version is much longer. It opens by assigning a role, "You are an AI assistant specialized in classifying customer support tickets," and places each variable inside its own XML tags:

```
<category_list>
{{CATEGORY_LIST}}
</category_list>

<ticket_content>
{{TICKET_CONTENT}}
</ticket_content>
```

A list of steps comes next: read and analyze the ticket, consider how it relates to each category, choose the most appropriate category, and explain the reasoning in detail.

The response format puts reasoning ahead of the answer. A `<classification_analysis>` section must quote the most relevant parts of the ticket, argue for and against each category, and rank the top 3 most likely categories. The verdict follows:

```
<classification>
<category>Your chosen category goes here</category>
<reasoning>A concise summary of your reasoning for choosing this category</reasoning>
</classification>
```

For this kind of work, Anthropic says that developers can test and refine prompts in the Workbench and build agents and workflows with its API. Its stated aim is for developers to integrate Claude into their apps and deliver production-grade agents faster.